**How many credentials fit in one Managed Agents vault? Is the cap per type?**

Twenty, and the cap is per vault. A vault in Claude Managed Agents (beta) is the store for credentials that sessions use, and it holds a maximum of 20 credentials. The limit applies across all credential types, so MCP credentials (keyed by `mcp_server_url`) and environment-variable credentials (keyed by `secret_name`) share the same allowance.

For example, a vault with 12 MCP credentials has room for 8 environment-variable credentials, not another 20. If you are planning one vault for an agent that talks to many services, add up the credentials of every type and check the total against 20.